Hana Okafor, the only IT administrator at a regional publisher, is about to roll out the Claude Office add-in and wants a few capabilities switched off for everyone from day one.

The manifest key for this is `disabled_features`, a comma-separated list of feature slugs, short identifiers in `<domain>.<action>` form, that the admin wants locked for users:

```bash
disabled_features='skills.authoring'
```

The slugs currently enforced are `skills.authoring`, `thumbs`, `addin.access`, `file.upload`, `web_search`, `permission_mode.accept_all_edits` and `permission_mode.dangerously_always_allow`. Hana lists the ones she wants, separated by commas, when she runs `/claude-for-msft-365-install:manifest`.

Unknown slugs are ignored so that the setting stays forward-compatible. A misspelled slug therefore locks nothing, and Hana should copy each one exactly from the list.